Switching advisor models midway, tightening the per-turn call cap, changing the advisor's output limit or toggling its caching all carry a risk when the conversation already contains thinking blocks. So does taking the Claude API's beta advisor tool out altogether. Those thinking blocks become invalid, and a 400 error is possible if the executor model, the one handling the request, runs the prefix check. The cause is that removal and changes to `model`, `max_uses`, `max_tokens` or `caching` are each an edit to `tools`.